**Writing, trimming and saving a Claude skill**

Writing a Claude skill (instructions Claude opens when a job matches) comes after scoping it. In the same chat, Claude Academy's AI Fluency for Scientists (beta) course has you ask:

```
Now write the skill. Show me the markdown instructions before you save it.
```

Read the instructions and get rid of anything confusing or unnecessary. Then tell Claude to save the skill, and give it a name you will remember. If Claude can't save skills for you, ask it for a step-by-step guide.